The single agent loop kit (anthropics/single-agent-loop-kit) can start on a system that has no eval, because its baseline step builds one with the user. It does need two things that only the user can give: a way to run the system on a test request outside production, and someone who can say what a correct outcome is for the common requests. If either is missing, the README says to sort that out first, and gives its reason: "Without a score, a migration is a matter of opinion."